Sofia, a platform engineer, inherits a Claude Code plugin whose manifest lists almost nothing, yet all of its parts load. She wants to understand how Claude Code finds them, and whether adding an extra commands folder would hide the existing one.

The mechanism is auto-discovery, which the plugin-structure skill in Anthropic's plugin-dev plugin describes in six steps:

1. Claude Code reads `.claude-plugin/plugin.json`, the manifest, when the plugin is enabled.
2. It scans `commands/` for `.md` files.
3. It scans `agents/` for `.md` files.
4. It scans `skills/` for subdirectories containing `SKILL.md`.
5. It loads hooks from `hooks/hooks.json` or the manifest.
6. It loads MCP servers from `.mcp.json` or the manifest.

Her extra folder hides nothing. Custom paths in `plugin.json` supplement the default directories rather than replacing them, so components in both places load.